When a server-side tool reaches its iteration limit, the Claude API returns a response that a manual tool loop should continue from. In Python, the loop adds `response.content` to the history under the `assistant` role, supplies no tool result, and sends the request again with the longer history. The value of `stop_reason` that signals this case is `"pause_turn"`.

```python
while True:
    ...  # stream the turn into response
    if response.stop_reason == "pause_turn":
        messages.append({"role": "assistant", "content": response.content})
        continue  # re-send
    ...
```